# Anatomy of a one-line answer instruction for Claude Sonnet 5

Anthropic tested three final-answer instructions on a 20-issue triage job in August 2026, running Claude Sonnet 5 with prompt caching on, three runs each. The cheapest read:

```text
4. Finish with exactly one line in this form: DECISION | LABEL | REASON where DECISION is one of: triage-now, needs-info, close-duplicate; LABEL is one of: bug-confirmed, needs-more-info, duplicate-candidate, feature-request, upstream-issue, perf, ui-polish; REASON is one clause under 15 words. Output nothing after that line.
```

**Its parts.** The instruction fixes the shape (one line, three fields), enumerates the permitted values for DECISION and LABEL, bounds the only free-text field to a clause under 15 words, and closes by forbidding anything further.

**Its baseline.** The original asked for exactly two lines, a LABEL and a SUMMARY, and already included "Be concise." Against that baseline the one-line form still used 39% fewer output tokens, and a run cost about $0.49 instead of about $0.57 (13% less from the unrounded means).

**Its opposite.** A third instruction requested a memo under six headings (problem summary, evidence, duplicate check, recommended label, next steps, confidence) and added "Be thorough and explicit." It generated six times the output tokens of the two-line answer and cost 2.8 times as much as the one-line answer.

**What did not cause the gap.** `max_tokens` was 700 for the two short formats and 3,000 for the memo, and no response hit its cap, so truncation played no part.

**What the token counts include.** The requests sent no thinking setting, which leaves Claude Sonnet 5 at its default and does not disable thinking. About half of the responses included thinking, and the output token totals above count it.